The agent behind a ski resort's morning snow report pulls lift status and weather through tools on the Claude API. Its developer wants to add a line such as "40 seconds used so far" right after each tool's output to hurry things along.

That line is a signal: a count the model can see and pace itself to. A task budget, a last-call message and the elapsed time all belong to this group. All three share a risk: some Claude models read harness text (text written by the application's loop code) as a possible prompt injection when it sits inside a tool result or directly follows one.

The behavior depends on the model, so the developer checks the migration guidance for the exact Claude model in use before adding any signal, and then runs the eval with the signal in place.